Olumide looks after a gateway for a regional newspaper's engineering team. It isn't ready to forward a new kind of safety-check request, so he wants Auto mode to keep checking actions the way it did before the update, and his first instinct is to add a line to the gateway's YAML file.

The setting he needs is `inferenceGatewayAutoModeServerChecks`, which Claude Desktop v6.28899.2 (2026-11-19) turned on when unset, handing Auto mode's safety check to the gateway's provider on Gateway connections. Setting it to `false` kept the built-in safety check. Two conditions apply: the value takes effect after users relaunch the app, and it works only until Claude Code drops the built-in check, so it buys time to prepare the gateway.

The YAML edit would backfire. Adding the key to `gateway.yaml` stops a Claude apps gateway from starting, so Olumide must leave it out of that file.